Hana runs a data loss prevention (DLP) tool that compares files against a list of known hashes. To check documents in Claude projects, she has been downloading each one, hashing it locally and comparing the result. Many of them turn out to be copies of each other.

The Claude API compliance endpoint `GET /v1/compliance/apps/projects/documents/{document_id}/metadata` removes most of that work. Its response carries `md5` and `size_bytes`, and both are computed over the UTF-8 encoding of the document text. A DLP consumer can use them to dedupe documents or match hashes without downloading every document.

Hana's reference hashes need to be MD5 values of UTF-8 encoded text for the comparison to line up. When a match needs a closer look, she fetches the text from the sibling endpoint `GET /v1/compliance/apps/projects/documents/{document_id}`.